**Q: How do I confirm from the terminal that Anthropic's service account really got access to my Google Cloud KMS key?**

Read the key's IAM policy with `gcloud`:

```bash
gcloud kms keys get-iam-policy <your-key-name> \
  --project=<your-project-id> \
  --location=<region> \
  --keyring=<your-keyring-name>
```

Fill in the key name, project ID, region, and keyring name for the key you use with Claude's customer-managed encryption keys (CMEK), then look for the grant to Anthropic's service account in the output.

A missing grant can come from domain restricted sharing, an organization policy that blocks the grant until you add an exception. When the grant is present and verification still fails, check the key's organization label (your Anthropic organization ID in lowercase) and confirm that the primary key version is enabled.